**`computer_20251124` on Claude Fable 5.2 and Claude Mythos 5.2**

`computer_20251124` is the earlier computer use tool. On Claude Fable 5.2 and Claude Mythos 5.2, a `tools` entry of this type returns a 400 error on every platform except Amazon Bedrock, where the earlier tool works. Its replacement is the `computer_toolset_20260801` toolset. Drop the earlier tool's beta header, send the entry with no `name` or display dimensions, and update your agent loop for the toolset. The `tools` entry in JSON:

```json
{"type": "computer_toolset_20260801"}
```